Usage analytics is the Enterprise Admin Console feature that counts sessions and tokens for Claude Desktop third-party (Desktop 3P) deployments. The counts cover activity in two parts of the app: the Claude tab and the Code tab. The feature is off by default. Two kinds of organization can't turn it on: those that are HIPAA-ready and those that have customer-managed encryption keys.